**How to Work with the Revised Terminal Screens in Claude Code 2.1.286**

Version 2.1.286 of Claude Code, Anthropic's agentic coding tool, changed several interactive screens. The steps below describe how they behave in that release.

**To view a hook,** run `/hooks`. The screen opens on one list of your configured hooks, grouped by event. Select a hook and press Enter once. Reaching the same view used to take three presses of Enter.

**To check or change the output style,** open the output style picker. It opens on the style you are currently using instead of on Default, and each style's description sits on the line under its name. Number keys no longer pick a style.

**To change the theme,** open the theme picker, which is now a scrolling list that fits your terminal instead of pushing the preview off screen. Number keys do not pick a theme either.

**To edit a prompt outside Claude Code,** press Ctrl+G for the external editor. If your editor takes a line number, it opens on the line your cursor is on in the prompt.

**To work through permission requests,** read the count on the prompt. When several requests stack up, the prompt shows a count such as "2 of 5". The prompts also look more alike than before. Those for fetch, skill, file read, sandbox network, Claude in Chrome, workflow script and notebook edit now match the look of file edit prompts, and Bash, PowerShell and Monitor prompts show the command between dashed lines.